**Long conversations that compact while a tool is busy**

A long Claude Messages API conversation can reach its token threshold and compact while an async tool, one whose result arrives in a later request, is still working. If the conversation lives on a message thread, this is the moment to move off it. The rule applies whenever a call is still running at the `compaction` block: the conversation is sent without the `thread` parameter.